For a one-page view of where the business stands, Claude can gather five items: cash, how sales are trending, the pipeline, the calendar for the current week, and the single matter most in need of the owner's attention. This overview uses all connectors instead of a short list of named tools. It comes from the business-pulse skill in the Small Business plugin, which Pro, Max, Ultra, Team and Enterprise users can add on the web or in the Claude desktop app.